**The "+ Invite" button in the Claude Console**

The "+ Invite" button starts the process of inviting members to a Claude Console organization. It sits in the upper right corner of the Members page (platform.claude.com/settings/members), and using it requires logging in as an Admin. After clicking it, the Admin enters the email addresses of the people to invite, selects their role from the drop-down, and finishes by clicking "Send Invites."